**What exactly is Webflow on the Claude Marketplace? I've seen the name but don't know what category it's in.**

Webflow appears on the Claude Marketplace under the label "Agentic Web Marketing Platform," and it is marked as powered by Claude. Its purpose is building, managing, and optimizing digital experiences and high-performing websites. The built-in tools are aimed at four groups: marketers, designers, developers, and agents. Agents are named as users of the platform alongside the three human roles.